**Running an MCP server for Claude without sessions**

Keeping no session between requests is the simplest way to shape an MCP server, and a tool such as `roll_dice`, which rolls dice and reports the total, needs nothing more. Claude's JavaScript MCP quickstart takes this stateless approach over Streamable HTTP, so every MCP message arrives as its own POST to `/mcp`. The MCP TypeScript SDK option that turns sessions off is `sessionIdGenerator: undefined`:

```js
new StreamableHTTPServerTransport({ sessionIdGenerator: undefined })
```

The class is exported from `@modelcontextprotocol/sdk/server/streamableHttp.js`.